Claude's reply text is absent from the telemetry of Claude for Excel, PowerPoint, Word and Outlook unless an administrator-managed settings document delivers the custom OpenTelemetry collector. Under such a document, and subject to the content categories the administrator picked, the span for a main-conversation model call (`agent.stream`) can carry the reply's text blocks. The attribute size cap may cut that text short, so the untruncated character count travels alongside it. The text is stored in `response`, which is classed as a content attribute, and the count in `response_chars`.